**We export OpenTelemetry from Claude Desktop on 3P to our own collector. Some of the data seems to take a different network route from the rest. Is that possible?**

It is, because the export has two sources. The app's own events go through the app proxy, which comes from `egressProxyUrl` or `egressProxyPacUrl` in managed configuration if one is set and from the OS proxy settings otherwise, with PAC rules applied per request. Claude Code metrics and logs go through the same single proxy as inference, the one resolved for your inference endpoint. When a PAC (proxy auto-configuration) script answers differently for the collector and for the inference endpoint, the two streams can take different routes, so make the collector reachable on both.